**How to create an action template with the action-creator skill**

The action-creator skill belongs to the email-agent demo in Anthropic's claude-agent-sdk-demos repository. It produces action templates, which are TypeScript files that become one-click buttons in the demo's chat interface. When a user asks for one, the skill gives Claude these steps.

1. **Clarify the user's context.** Find out who the user's vendors, customers and teams are, what their workflows look like, and which parameters change from one execution to the next.
2. **Write the TypeScript file** in `agent/custom_scripts/actions/`.
3. **Create it with the Write tool.** The file needs proper imports from "../types", a user-specific config (not a generic one), a parameter schema holding all required fields, a handler with error handling, and clear messages for success and failure.
4. **Test the parameters** by checking that every required parameter is defined.
5. **Confirm with the user** that the action matches their workflow.

The first step feeds the skill's best practices on specificity. Templates should be tailored to the user's actual vendors, customers, teams and processes. Names should describe the particular operation, so a generic name like "send-email" is ruled out in favor of one such as `send-payment-reminder-to-acme.ts`. Parameter schemas should be rich, with clear types and descriptions.

For step 2, the skill ships three example files to consult for common patterns. `templates/send-payment-reminder.ts` sends invoice reminders to a specific vendor. `templates/forward-bug-report.ts` forwards bugs to engineering with AI analysis. `templates/archive-old-newsletters.ts` archives newsletters from specific sources.